Four Claude models count as current: Claude Fable 5.1, Claude Opus 5.5, Claude Sonnet 5.5 and Claude Haiku 5.5. They accept much larger `max_tokens` values, up to 128K output tokens, and they reject Claude API requests that end with an assistant message. The Haiku name appears on both sides of the current and legacy divide. Version 5.5 is the current one, and the legacy one is Claude Haiku 4.5, addressed in requests as `claude-haiku-4-5`.